**Q: How does business-pulse produce revenue and receivables figures from Zoho Books?**

Everything comes from `list_invoices`, because the business-pulse skill in Anthropic's Small Business plugin says Zoho Books exposes no P&L (profit and loss) report endpoint. For month-to-date revenue, the call uses `date_start`/`date_end` for the month and `response_option=3`, which returns the count and the summed `total`. Claude must say that this is invoiced revenue, not a P&L.

Outstanding receivables use `status=unpaid` with `response_option=3`, giving a summed `balance`. Aging and overdue invoices use `status=overdue` sorted by `due_date`. Each item carries `due_days` (for example "Overdue by 323 days"), `customer_name`, `balance` and `email`, and Claude has to bucket the items by due date itself.